For defensive cybersecurity work, Anthropic offers verified organizations the model behind Claude Fable 5 under a separate name. Nothing differs in the specifications or the price, because the two are one model. This offering, which Anthropic bills as its most capable model for research in cybersecurity and biology, is called Claude Mythos 5.